Priyanka runs platform operations at a logistics company. Her team has an API key whose label no longer matches its use, and she wants to fix that from a script without creating a replacement key.

The Claude API has an endpoint for changing a key that already exists: Update API Key. It is called as `POST /v1/organizations/api_keys/{api_key_id}` and updates an existing API key belonging to an organization. In the Claude API reference it sits in the beta section, under organization API keys, so Priyanka should treat it as a beta endpoint. Her script sends a POST request to `https://api.anthropic.com/v1/organizations/api_keys/` followed by the key's ID, with a JSON body describing the change. The method is POST even though the call modifies an existing key.